`requestDisplayMode({ mode: "fullscreen" })` in the MCP Apps SDK needs a recent click or key press in the MCP App view, one rendered instance of the app's UI. Claude refuses a request without one, such as a request made when the view loads or from a timer. The view must also have focus, so don't cancel `mousedown` on the button that makes the request. In this TypeScript, `app` is the view's `App` instance and `expandButton` is a button in its HTML:

```ts
expandButton.addEventListener("click", async () => {
  const { mode } = await app.requestDisplayMode({ mode: "fullscreen" });
  console.log(mode);
});
```